**Q: Our traces from Claude for Outlook show `org.type` as `external_gateway`. What is this field, and what does that value mean?**

`org.type` is an attribute of `agent.query`, the root span that the Claude for M365 add-in sends to a custom OpenTelemetry collector for each user turn. With a Claude account sign-in, it gives the plan type of the user's Claude organization, such as `claude_team` or `claude_enterprise`. With a Claude for Government sign-in, it always has the fixed value `external_gateway`.

The attribute is sent only with those two sign-ins. Members who sign in through the Enterprise Admin Console do not get `org.type` on their spans.